**Getting the agent helper to download again**

When sessions in Claude Desktop on third-party (3P) fail because the agent helper's download was interrupted, beginning a new conversation or a new task prompts another attempt to fetch that helper, the Claude CLI binary. A second trigger exists from version 4.23118.0 onward: the **Import** button in the claude.ai import wizard. Relaunching the app normally retries the download as well. On a device where Code has been turned off, that restart attempt does not happen; the setting responsible is `isClaudeCodeForDesktopEnabled` with the value `false`.